Planting plans from a landscaping app run short for a balcony and very long for an estate. The long ones get cut off, and users press "regenerate" only to hit the same wall.

With the Claude SDK's TypeScript tool runner (beta), the loop can resend a truncated turn with more room. A cut-off reply has the stop reason `max_tokens`. For a `runner` created by `client.beta.messages.toolRunner()` with `model: "claude-opus-5-6"`, `max_tokens: 1024` and `max_iterations: 10`:

```typescript
const MAX_TOKEN_CEILING = 8192;

for await (const message of runner) {
  if (message.stop_reason === "max_tokens") {
    const current = runner.params.max_tokens;
    if (current >= MAX_TOKEN_CEILING) break;
    const doubled = Math.min(current * 2, MAX_TOKEN_CEILING);
    runner.setMessagesParams((params) => ({ ...params, max_tokens: doubled }));
  }
}
```

`setMessagesParams()` flags state as modified, so the truncated message isn't appended and the next iteration retries the same turn. The `break` stops retries at the ceiling, and other turns proceed with the automatic append.